Before handing files to Claude for a task, a member should check whether any of them hold sensitive information and leave those out of what Claude can access. The reason is prompt injection: instructions hidden in material Claude works with can try to take over a task, and Anthropic's safety measures have not brought that risk to zero. Withholding sensitive files is part of the advice for people using Cowork on a Team or Enterprise plan where Cowork appears as its own option beside Chat.